**`sslmode=verify-full` for the Claude apps gateway's database connection**

`sslmode=verify-full`, placed in the `store.postgres_url` value, gives the Claude apps gateway a TLS connection to PostgreSQL in which the database's certificate is verified.

```text
sslmode=verify-full
```

Two things have to accompany it. The host name in the URL must be one that appears in the database's certificate, and the database's CA certificate must be added to the file that the `NODE_EXTRA_CA_CERTS` environment variable points to. The gateway's Google Cloud guide uses `sslmode=require` instead, which encrypts the connection but does not verify the certificate.